The Complete Onboarding Guide is one of the deliverables Claude produces in Claude Academy's volunteer management example. It lays out a step-by-step process that starts at a volunteer's initial inquiry and ends at the first assignment. Its contents are welcome materials, a 4-week onboarding timeline with phase-by-phase activities, background check procedures, training modules, and a 15-page volunteer handbook. The handbook covers policies, procedures, safety protocols and program information.